The Claude Cowork built-in browser, which is part of the Claude Desktop app, has the same browsing capabilities as Claude in Chrome, the extension that lets Claude work in a user's own Chrome browser. What differs is the dependency. The built-in browser doesn't rely on the user's own browser, so it works regardless of which browser the person normally uses. It is rolling out gradually on Pro, Max and Team plans, and on Enterprise plans where an owner has enabled it.